Fewer permission requests are a side effect of prompting Claude Fable 5.2 to be persistent. With text like the "Finishing work" block in the system prompt, which discourages unnecessary stops and offers to wait, the model pauses for approval less often than it otherwise would. A developer whose agent can take an irreversible step, such as a destructive database change, shouldn't count on the model's own pauses to catch it. Keeping a confirmation step of your own in place for risky or irreversible actions is the recommended practice.